**Letting Claude Code change files freely while still checking other commands**

You may be comfortable with Claude Code editing files and running everyday filesystem commands such as `mkdir` with no prompt, yet want to be asked about remaining commands that do more than read. The permission mode matching that is Accept edits. One condition matters: the continued asking for other commands that aren't read-only applies outside a cloud session. Cloud sessions run on Anthropic-managed VMs or on self-hosted environments that your organization operates.